**The `--sweep` flag of the entity-compliance skill**

`--sweep` runs the bulk status sweep (Mode 3c) of the entity-compliance skill in the corporate-legal plugin, part of Anthropic's claude-for-legal GitHub repository.

```
/corporate-legal:entity-compliance --sweep
```

Claude takes each entity whose status is `unknown` or `overdue` and asks about it one at a time, using this prompt:

> [Entity] / [State] / [Filing type] — currently showing as [status].
> Has this been filed? If yes, when and what was the fee?

The compliance tracker is updated after every confirmation, and a completion summary closes the run.